**Spotting a channel problem at launch**

A channel plugin that was never installed, or one missing from the approved allowlist, is flagged as soon as Claude Code starts: a warning line says what is wrong. After running a command such as `claude --channels plugin:fakechat@claude-plugins-official`, look at the startup screen for text explaining that the plugin's messages inject directly in this session, then check just beneath it for any warning. That text is the channels notice, part of Claude Code's research preview channels feature, which lets MCP servers push events into an open session.